Every morning Mateo, a mobile developer, pastes the same note into Claude Code: the release branch is frozen. He wants Claude to get it automatically.

A hook on `SessionStart`, the event that fires per session, handles this with plain text:

```bash
echo "The release branch is frozen this week."
exit 0
```

On `UserPromptSubmit`, `UserPromptExpansion`, `SessionStart` and `PostModelSwitch`, Claude Code adds plain-text stdout from a hook that exits 0 as context that Claude can see and act on. It doesn't add stdout that it failed to parse, so a note that starts with `{`, ends with `}` and isn't valid JSON would not reach Claude.

Mateo also wants the freeze mentioned when a long conversation is compacted. On `PreCompact`, a hook's stdout becomes instructions for the compaction summary, so a second hook can print a request to keep that detail.